A developer who works late notices that her long builds keep dying at the same time on the clock, whatever code they contain. She asks what could care about the hour.

The example runner-infra triage reference in Anthropic's oncall-kit offers a candidate. When CI jobs die at a consistent wall-clock time and a cron (a scheduled task), such as cleanup or image GC (garbage collection), fires at that time, it usually means the cron is killing or starving live jobs. The step has two parts: correlate the cron schedule with the failures, then propose rescheduling the cron. The reference is a fictional worked example, and it marks this particular row as unverified, with the provenance "seen 1×, unverified: INC-125". She compares the times of her dead jobs with the cron schedule first.